**When did Claude Code get support for MCP servers that I don't have to run myself?**

Anthropic announced support for remote MCP servers in Claude Code on June 18, 2025, and the feature was available in Claude Code at the time of that announcement. An MCP server exposes tools and resources that Claude Code can use, and a remote one is run by its vendor instead of on your machine. Anthropic's stated aim was to let developers connect their favorite tools and data sources to personalize their coding experience without needing to manage local servers.